# Troubleshooting: Claude Tag Mentioned Someone, but No Notification Arrived

These entries cover mentions in messages that Claude posts after being tagged in from Slack with Claude Tag.

**A mentioned colleague saw nothing.** Check the channel type and whether the colleague is a member. Slack delivers Claude's mention as it delivers any app-posted message. In a private channel, a non-member is not notified and cannot see the message until someone invites them. In a public channel, a non-member does get a notification in their Activity view, so ask them to look there.

**Slack never offered to invite the person.** The prompt to invite or notify someone outside the channel appears only for messages that you type yourself and never for Claude's messages. Claude cannot add anyone to a channel, and whether a mentioned person is notified is not its decision. Invite the person yourself if they should follow the thread.

**The on-call group's handle appears, but nobody was alerted.** Claude probably wrote the group's @handle as plain text, which notifies no one. Ask Claude to *notify* the user group rather than to include its handle. Claude then mentions the group, and Slack notifies its members.

**Claude answered with re-approval guidance.** Group mentions need a Slack permission that your workspace's Claude app predates. A Slack admin has to re-approve the app.

**Claude didn't ping the whole channel.** This is expected behavior. Claude never pings @channel, @here or @everyone.